**`invalid_grant` is a conditional relink trigger**

`invalid_grant`, when a token refresh returns it for a Linked billing customer in the Claude Platform OAuth beta, is grounds for linking that customer again. A failed refresh that made you stop refreshing the customer is treated alike. Neither one leads straight to an unlink. Two explanations have to be excluded first: a suspension, and a cause on your own side. If both are ruled out, unlink the customer and send them to approve your app again.